# Troubleshooting: giving a member's skill or plugin to a whole Claude Team or Enterprise organization

These entries are for Owners on Claude Team and Enterprise plans. A skill is a saved pipeline, such as a Claude Science analysis, and a plugin bundles several skills with their connectors.

**I'm unsure whether my organization's policy is set up for this.**
Open **Organization settings > Policy** and read the **Publishing** setting. Either **Open** or **Requires review** lets you proceed.

**The member published, but I haven't acted on it yet.**
When **Publishing** is **Requires review**, your approval is the next step. Find the member's request under **Organization settings > Requests**, open it, select **Approve**, and confirm.

**I can't tell which entry to configure.**
In **Organization settings > Plugins**, look for the **Member** mark. The entry without that mark is the published copy, and that is the one you set up for everyone.

**The member fixed a bug, but colleagues still get the old behavior.**
Editing a skill or plugin doesn't update it for the organization. Changes made after publication reach everyone only once the member publishes again, so ask them to do that.

**My settings don't have separate Policy, Requests, and Plugins pages.**
Your organization may have one combined page called **Plugins & skills**. Use its three tabs, **Policy**, **Requests**, and **Inventory**. The access choices in this layout are **Installed by default** and **Required**.